"Start over" is the option for a lost passkey in Claude's saved logins, available on the sign-in card or in your saved logins. It deletes the website logins locked with that passkey and can't be undone. Your accounts on those sites aren't affected, and Claude may stay signed in to sites where it's already signed in. Before selecting it, check your other devices, or select "Use your phone" and scan the code. Saved logins are in beta and rolling out gradually on Pro, Max, and Ultra plans in the US.